Claude Code's `/ship` doesn't commit your changes when the repository is public. In a terminal, it pushes the commits that are on a branch other than the default branch, and it opens a pull request if none is open. Before typing `/ship` in a public repository, commit the change yourself on a non-default branch.